A prompt cache miss across a long Claude conversation can come from one edit near the start of the prompt. Prompt caching in the Messages API reuses a stable prefix, and a change early in that prefix invalidates whatever comes after the change. The top-level `system` field precedes all messages, so rewriting it mid-session has this effect. Instructions known up front cache well there, because unchanged text lets subsequent turns read from cache, but instructions that only emerge later in the session fit badly in `system`.